**Q: I'm auditing how much the Skills Extension adds to the Model Context Protocol. What new surface does it bring in?**

Three protocol methods and nothing more. SEP-2640, the Skills Extension proposal (created 2026-04-23), introduces these:

- `skills/list` enumerates the skills a server serves.
- `skills/get` returns the entry for a single skill by URI.
- `resources/directory/read`, which is optional, lists the direct children of a directory resource.

It adds no other methods, no other message types and no other schema changes. Everything else runs on existing protocol surface: each file in a skill directory is exposed as an MCP resource, conventionally under the `skill://` URI scheme, and its content is served through `resources/read`. SEP-2640 is preserved as a record of the accepted design, so protocol changes made after finalization are not reflected in it.